Means in a hillclimb eval report never include failed attempts or truncated rows, so a reader needs another way to see that some work went unscored. The renderer provides it through a badge reading "WARNING N not scored". Behind the badge are the failures logged in `errors.jsonl` plus every `status:truncated` row. The hillclimb/v2 `state.json` records the counts per version in the `errors` object of a `Variant`, which has a `total`, a `by_class` map from class to number, and a `truncated` number:

```ts
{ total: number, by_class: { [cls]: number }, truncated: number }
```